**Q: So I've listed our Code Artifacts with the Compliance API, and I'd love to show who made each one. How do I find the owner, and why does the same ID seem to appear twice?**

The owner is reported in two places by `GET /v1/compliance/apps/code/artifacts`. `owner_user_id` holds the identifier alone, and the `user` object holds `id` and `email_address`. In Anthropic's example response, both identifiers are tagged IDs with the `user_` prefix:

```json
{
  "owner_user_id": "user_01WxYzAbCdEfGhJkMnPqRsTu",
  "user": {
    "id": "user_01WxYzAbCdEfGhJkMnPqRsTu",
    "email_address": "jane.doe@example.com"
  }
}
```

They differ in when they are null. Both are null for Artifacts published by an agent session. `user` is also null if the owner's account was deleted or the owner no longer belongs to an organization that the key may read. Once set, `owner_user_id` survives account deletion or the owner leaving every organization under the parent.